**Judge output format in the Claude Cookbook RAG evaluation**

The end-to-end evaluation in the Claude Cookbook guide "Retrieval augmented generation" (RAG), published July 2, 2024, used Claude 3.5 Sonnet as a judge model. For each question, the judge compared the pipeline's Generated Answer with a reference Correct Answer and returned XML. A `content` element wrapped an `explanation` element and an `is_correct` element set to `true` or `false`:

```xml
<content>
<explanation>The Generated Answer is correct. ...</explanation>
<is_correct>true</is_correct>
</content>
```